**Q: We ship one codebase that talks to Claude through several clouds. Is there a single MCP connector header value that works everywhere, so I don't need per-platform config?**

There are two. Both `mcp-client-2026-11-21` and `mcp-client-2025-11-20` are accepted on all four platforms that offer the feature: the Claude API, Claude Platform on AWS, Claude Models on Google Cloud (Anthropic managed), and Microsoft Foundry. The MCP connector, which links a Messages API request to remote Model Context Protocol (MCP) servers, is in beta, so each such request has to carry one of its beta headers. Avoid `mcp-client-2026-09-15` as your shared value, since only the Claude API and Google Cloud list it. The older `mcp-client-2025-04-04` is deprecated.